**Code review: is passing a dict to `fallback_credit_token` a bug?**

*A teammate sends an object there. I was sure the field was just a string.*

Both shapes are valid in the fallback credit beta (`fallback-credit-2026-07-01`) on the Claude Messages API. The token comes from a refusal and lowers the cost of retrying on another model. The shapes differ in what happens when the token fails. As Python SDK arguments:

```python
# Plain string (default behavior): a failed token returns a 400 error
fallback_credit_token=token

# Object: a failed token still gets an answer, at the normal price
fallback_credit_token={"token": token, "mode": "best_effort"}
```

Your teammate picked `best_effort` mode, so the retry is served even if the discount doesn't apply. With the bare string, the same failure would surface as an HTTP 400.